`environment_id` is a read-only String setting of a Claude Tag Slack channel, returned under `items.settings` by the Anthropic Terraform provider's `anthropic_beta_claude_tag_slack_channels` data source. It takes one of two forms. A value starting with `env_` is the environment Claude's sessions run in. A value starting with `ccpool_` is the identifier of a self-hosted runner pool. Among the channel and the settings levels above it, the nearest level that sets it decides.

```hcl
data "anthropic_beta_claude_tag_slack_channels" "example" {
  slack_workspace_id = "T0123ABCD"
}

output "environments" {
  value = data.anthropic_beta_claude_tag_slack_channels.example.items[*].settings.environment_id
}
```